A pull request for a real-estate-exam tutoring agent bundles a model swap, a shorter prompt and a lower reply cap, all meant to speed up its Claude API calls. The reviewer hesitates. If answers get faster but worse, nobody will know which edit did what. She asks the author to find a more careful method first.

The Claude Cookbook notebook on latency optimization demonstrates one. After building a latency eval (a test of how long responses take) for a sample agent, it applies techniques one by one, not all together. It also checks that output quality stays above a threshold, a minimum acceptable level.

The author can copy that structure by splitting the pull request into three, setting a quality bar, and measuring speed and quality for each change. The cap deserves attention: at `max_tokens`, the API cuts a response off, perhaps mid-sentence or mid-word.